# Two Systems, Two Sets of Access: An `ant apply` Job's Identities

A GitHub Actions job that runs `ant apply` (`ant` CLI 1.30.0 or later) talks to the Claude API, where it creates and updates resources, and to GitHub, where it pushes the lockfile `claude-lock.json`. Each side grants access separately.

## Access to the Claude API

Use Workload Identity Federation rather than a stored API key. The job requests an OIDC identity token from GitHub with the audience `https://api.anthropic.com` and writes it to a file. The identity must reach the organization and workspace in the lockfile.

```yaml
environment: agents-prod
permissions:
  id-token: write
  contents: write
env:
  ANTHROPIC_FEDERATION_RULE_ID: fdrl_...
  ANTHROPIC_ORGANIZATION_ID: 00000000-0000-0000-0000-000000000000
  ANTHROPIC_SERVICE_ACCOUNT_ID: svac_...
  ANTHROPIC_IDENTITY_TOKEN_FILE: /tmp/gha-jwt
```

`id-token: write` is what allows the token request. Two settings on the federation rule follow from this configuration:

- **`subject_prefix`.** A job that names an environment gets a `sub` claim of `repo:<owner>/<repo>:environment:agents-prod`, and the rule must match that value.
- **Workspace.** Enable the rule for only the workspace stored in `claude-lock.json`, and the exchange works without a workspace ID.

Protect the `agents-prod` environment in GitHub with required reviewers and restrict it to main.

## Access to the repository

`contents: write` lets the job push the lockfile commit. It isn't enough when your rules block direct pushes to the default branch. In that case the lockfile never lands, and the next run creates the new resources again, or refuses to apply if the earlier run also updated a resource. To allow the push, add a GitHub App to the ruleset's bypass list and set `token` in the `actions/checkout` step to that app's installation token.